A real-estate analytics company produces overnight market reports. Some steps are plain Claude API requests, one uses fast mode, one relies on message threads, and the research step runs as a Claude Managed Agents session. The developer hopes to halve the cost of the whole pipeline by letting it finish slowly.

The Batch API gives 50% off every token for results within 24 hours, and it combines with most other cost levers on Claude Platform, including prompt caching, since cached tokens get the discount too. It does not combine with three things: fast mode, message threads, and Claude Managed Agents sessions.

The plain requests can therefore move to the Batch API. The fast mode step, the message threads step and the Managed Agents research session cannot be batched in their current form, so the developer should leave them out of the expected savings.